Kwame glues notes from other agents onto raw tool output in his code-migration team, and in the transcript he cannot tell where a file listing ends, where a teammate's note begins, or who wrote it. The Python recipe "Multi-agent teams under latency pressure and budgets" in the Claude Cookbook formats such notes in `Hub.drain`, a method of the `Hub` object that holds each agent's inbox and event:

```python
def drain(self, name: str) -> str:
    msgs, self.inbox[name] = self.inbox[name], []
    self.event[name] = asyncio.Event()
    if not msgs:
        return ""
    body = "\n".join(
        f'<agent-message from="{m["from"]}">\n{m["content"]}\n</agent-message>' for m in msgs
    )
    return f"\n\n[Messages received while you were working:]\n{body}"
```

The method empties the agent's inbox and replaces its event with a fresh one. Each message is wrapped in an `<agent-message>` tag naming its sender, under the header `[Messages received while you were working:]`. With nothing waiting, it returns an empty string.